**Q: Weird one: at turn 5 a system message told Claude to answer in Spanish and withdrew a tool. Since we compacted, neither seems to be in force. Bug?**

That is expected with on-demand compaction on the Claude API (beta `compact-2026-09-04`). Text instructions in `role: "system"` messages, along with `tool_addition` and `tool_removal` blocks, stop applying once you adopt the `compaction` block if they sat inside the messages that were summarized. Adoption is the first request that sends the block in place of those messages.

Re-declare them in a `role: "system"` message directly after that request's new `user` turn. One exception covers tools only: when the block carries a `tool_changes` field, the tool changes carry over and you re-declare none. The Spanish instruction is text, so it needs restating either way.